"Why does Anthropic keep rejecting a key that has every permission?" asks the developer of a bike-share support chatbot. She wants her Claude data encrypted with her company's own Google Cloud KMS key, and she labeled it with the organization ID typed in capital letters.

She is setting up customer-managed encryption keys (CMEK), and Anthropic's verification looks for one exact label on the key. The label's name is `anthropic-org-<ORGANIZATION_UUID>` and its value is `true`. Without it, verification fails.

`<ORGANIZATION_UUID>` stands for the Anthropic organization ID: the UUID written in lowercase, without the `org_` prefix. She can copy it from the Organization settings page in the Claude Console, or from **Organization and access** under **Organization settings** in claude.ai. After setting the label with the lowercase ID and the value `true`, she verifies the key again.